While reviewing a pull request, Mei notices that a junior colleague has pasted the tokens Zoom returned during testing into the project's settings file, right under the client ID. She wants a clear rule to point to in her comment.

The Zoom plugin in Anthropic's knowledge-work-plugins repository (under partner-built) supplies one in its OAuth environment variables reference. It lists three values apart from the standard `.env` keys, under the heading "Runtime-only values":

- `ZOOM_AUTH_CODE`
- `ZOOM_ACCESS_TOKEN`
- `ZOOM_REFRESH_TOKEN`

The instruction for them reads: "Generate these at runtime and keep in secure storage." Mei asks her colleague to take the tokens out of `.env`, have the app generate the authorization code, access token and refresh token while it runs, and keep them in secure storage.